# Reference note: Claude Code's files in your home directory

Two similarly named paths in your home directory belong to Claude Code, and they serve different purposes.

**`~/.claude/settings.json` is yours to edit.** It is the user settings file, stored in the `.claude` folder of your home directory. Whatever you save in it applies to you in every project on that machine, which makes it the home for personal preferences: theme, editor mode, default model and your own permission rules. Its reach ends at that machine, so teammates' computers and cloud sessions are unaffected by it.

**`~/.claude.json` is maintained by Claude Code.** This file is separate from the four settings files (user, shared project, project local and managed). Claude Code writes it for itself, and there is no need for you to edit it. Its contents are:

- your account details
- MCP server configurations
- per-project state, such as trust decisions
- the global config keys that `/config` writes on your behalf

**The folder's path on Windows.** Wherever `~/.claude` appears, Windows uses `%USERPROFILE%\.claude`. The user settings file is therefore `%USERPROFILE%\.claude\settings.json`.

**Choosing another location.** Set `CLAUDE_CONFIG_DIR` when you want the home-directory files kept somewhere else. With it set, Claude Code stores your settings, session history and plugins in the location you name rather than in `~/.claude`. If you look for your user settings in `~/.claude` and come up empty, check whether `CLAUDE_CONFIG_DIR` points elsewhere.

A bare `.claude` path, as in `.claude/settings.json`, refers to something else: the `.claude` folder inside a project.